Sofia is building a provider lookup screen for a scheduling app and works in Claude Code all day. She wants real US provider records available in her terminal session so she can see what data her screen has to display.

The NPI Registry integration installs in Claude Code as a plugin and gives Claude access to the CMS registry of National Provider Identifiers (NPIs). Sofia first adds the healthcare marketplace, then installs the plugin from it:

```
/plugin marketplace add anthropics/healthcare
/plugin install npi-registry@healthcare
```

Next she restarts Claude Code. After the restart, she verifies that the server is connected:

```
/mcp
```

With the server connected, she can ask Claude to validate an NPI, look up a provider record by number, or search for providers by name, location or specialty.